Which numbers belong on the report? A developer at a car wash membership service has an empty dashboard, a new ticket classifier running on Claude Haiku 5.5 through the Claude API, and a review meeting on Friday.

Anthropic's example evaluation for ticket routing tracks two key metrics. Accuracy reflects how often the predicted intent, meaning the category Claude assigns, matches the ticket's actual intent. Cost per classification is calculated from the input and output tokens that each call used, which the Python SDK exposes as `message.usage`.

Neither number can be produced without test cases, so the developer first needs tickets paired with their actual intents. The two metrics are also not a complete list for every team. Depending on which factors matter to the car wash service, Claude might need to be assessed on other axes as well.